**What `Permission 'UNKNOWN' denied` means**

`Permission 'UNKNOWN' denied` is text that can appear in a 403 on Claude Models on Google Cloud (Anthropic managed), where Google Cloud checks each request before forwarding it to Anthropic. It means Google Cloud doesn't offer the route that the request used. Check the request's path. Although the wording mentions a permission, no IAM role fixes this error.